**Cross-origin redirects in the Anthropic Ruby SDK**

A cross-origin redirect, one that sends a request on to another origin, makes the Anthropic Ruby SDK drop the `Authorization` header when it follows it. Moving from `http` to `https` on the same host counts as a change of origin. In the release for Claude API version `2026-10-21` the API key is sent as `Authorization: Bearer <key>`, so it is dropped along with the header.